**Q: Does Anthropic's small-business plugin have a concrete walkthrough of adding an email to a CRM deal? I learn better from examples.**

Yes. The crm-autopilot skill in the small-business plugin, published in the GitHub repository anthropics/knowledge-work-plugins, includes a worked example in `small-business/skills/crm-autopilot/reference/examples/log-email-happy-path.md`. It shows an email thread being logged to an existing HubSpot deal, and it is labeled the "happy path," the case without complications: the contact already exists, the deal resolves unambiguously, and the activity logs cleanly.

The data is made up. A user views a three-message thread titled "Acme Q2 pricing follow-up" with `sarah.lin@acme.com`, an existing HubSpot contact associated to exactly one open deal, "Acme Q2 Expansion" (proposal sent, USD 18K, close date May 15).